**Q: I keep hearing about Claude for Excel. Is it one of those tools where I paste a range of cells into a chat window and it only sees that bit?**

No. Claude for Excel brings Claude directly into your spreadsheet workflow, where it appears as a sidebar. From there it can read your entire workbook: every tab, every formula and every relationship between cells.

You talk to it in plain language, and it helps you understand, fix and extend what is already there. In practice that covers explaining how the tabs of an inherited model connect, tracing and fixing formula errors, running what-if scenarios, and building new calculations that reference data across sheets. Claude for Excel is available on all paid plans.